An inventory controller adds up fastener quantities from two files and gets a figure that matches nothing on the shelves. One file counts single pieces and the other counts cartons. The "absent is not zero" guidance in Anthropic's Claude for Manufacturing plugin lists this as a plant-specific version of the missing-data mistake: "Units differ and nothing announces it." Its examples are each versus box of twelve, inches versus millimetres, and pounds versus kilograms. The plugin's skills are told to detect the unit-of-measure column, the field saying what each quantity is counted in, and to flag a mismatch rather than silently summing across it. The guidance states the reason plainly: "A total computed across two units is not a total."